**Design note: SSO for a Claude Enterprise organization and a Claude Console organization under one parent**

*Context.* A company has an Enterprise plan organization and a Console organization linked to the same "parent org" and sharing single sign-on (SSO) settings. The same reasoning holds with a Team plan.

*Connection.* SSO is set up from the **Authentication** section of **Organization and access** in Claude (claude.ai/admin-settings/organization) or **Identity and access** in Console (platform.claude.com/settings/identity), a page that shows only after working with Sales to enable SSO or completing a merge proposal. The admin clicks "Setup SSO" (or "Manage SSO"), follows the guide for the Identity Provider (IdP), and passes the Test Single Sign-on prompt at the end.

*Groups.* We will create a unique IdP Group for each organization, which is worth considering whenever several Claude or Console organizations connect to one parent. Group mappings are the related provisioning feature.

*Provisioning.* Deciding which users are provisioned to each organization calls for additional JIT (Just-in-Time) or SCIM provisioning setup. The same configuration can assign roles or seat tiers automatically from IdP group membership, and SCIM directory sync handles automatic provisioning and deprovisioning.

*Console entry point.* IdP-initiated login, which begins from the IdP, is not currently supported for a Console organization that shares SSO settings with a Team or Enterprise organization. Users who try it are redirected to claude.ai. If the IdP permits, we will add a bookmark named "Claude Console" pointing to:

```
platform.claude.com/login?sso=true
```

That link takes users to Console for SP-initiated login, which begins at the service provider.